# Lab exercise: assert that kept thinking holds after compaction (Python SDK)

**Goal.** Verify that a thinking block in a turn kept after Claude API compaction (beta) passes the prefix check, which compares sent-back thinking with the conversation that produced it.

**Setup.** Use one model that runs the check for every request, here Claude Fable 5.1. A model unable to read a thinking block drops it with no error. The config below turns a failed check into a 400.

```python
import anthropic
from anthropic.types.beta import BetaThinkingConfigParam

client = anthropic.Anthropic()
THINKING: BetaThinkingConfigParam = {
    "type": "adaptive",
    "block_binding": {"prefix_mismatch_behavior": "error"},
}
COMMON = dict(
    model="claude-fable-5-1",
    system="You help schedule a garden project. Keep answers short.",
    betas=["compact-2026-09-04", "thinking-binding-controls-2026-08-01"],
    thinking=THINKING,
)
```

**Steps.** Hold two exchanges with these settings and store the four messages in `history`. Confirm that the second reply contains a thinking block. Then summarize the first exchange and send the block, the kept exchange and a new `user` message, in that order.

```python
summary = client.beta.messages.create(
    **COMMON, max_tokens=16000, messages=history[:2],
    compaction={"type": "summarize"},
)
assert summary.stop_reason == "compaction"

history = [
    {"role": "assistant", "content": summary.content},
    *history[2:],
    {"role": "user", "content": "When should planting start?"},
]
result = client.beta.messages.create(**COMMON, max_tokens=8192, messages=history)
assert len(result.input_transformations or []) == 0
```

**Interpreting the outcome.** A pass is a 200 with nothing in `input_transformations`: no thinking block failed the check, and none was dropped. A failure is a 400 reporting that the block is bound to a different conversation. The error message opens with the path of the first failing block, which tells you which message to inspect.